An application on Claude Haiku 4.5 or 5.5, on Claude Sonnet 5, 5.5 or 5.6, or on Claude Opus 4.8, 5, 5.5 or 5.6 can ask the Claude API for schema-conforming JSON. The same holds for Claude Fable and Claude Mythos in versions 5, 5.1 and 5.2, except in a CMEK organization. Code still running on the earlier Claude Opus 4.5, Claude Opus 4.6, Claude Opus 4.7 or Claude Sonnet 4.6 has the capability too. The feature that all of these models share is structured outputs.